**Q: My Java test creates a Managed Agents vault credential and asserts that the response echoes the refresh token I sent. It fails. Bug?**

It isn't a bug; the assertion is wrong. Claude Managed Agents vaults (beta) treat the secret values you supply as sensitive, write-only fields, and API responses never return them. That covers `token`, `access_token`, `refresh_token`, `client_secret` and `secret_value`.

The field names vary by SDK, but the rule is the same everywhere. Java and PHP write the multi-word ones as `accessToken`, `refreshToken`, `clientSecret` and `secretValue`. C# and Go use `Token`, `AccessToken`, `RefreshToken`, `ClientSecret` and `SecretValue`. So in your Java test, `refreshToken` can be sent when creating the credential but cannot be read back through the API afterward.